Sofia wrote an action for the Claude Agent SDK email agent demo that records an expense. It answers with one line of text, and she would like a chart to come back with that confirmation.

The demo's UI State and Components Specification, an undated proposal with an unchecked checklist, extends the TypeScript type for an action's outcome:

```typescript
interface ActionResult {
  success: boolean;
  message: string;
  data?: Record<string, unknown>;
  components?: ComponentInstance[]; // NEW
  suggestedActions?: ActionInstance[];
  refreshInbox?: boolean;
}
```

`success` and `message` are required. `data`, `suggestedActions` and `refreshInbox` are optional, and so is the new `components` field. It holds component instances, each naming a component and the persistent UI state that it shows. Sofia's result, with IDs she chose for the instance and component, could be:

```typescript
const result: ActionResult = {
  success: true,
  message: "Expense added",
  components: [
    { instanceId: "chart-1", componentId: "spending-chart", stateId: "financial_dashboard" }
  ]
};
```